**A third-party tool has a field labeled "Compliance Access Key" for Claude Enterprise. Is that a separate product from the admin keys?**

It's the same kind of key under another name. When an Enterprise Admin API key holds nothing but Compliance API scopes, it is also called a Compliance Access Key. You make it like any other Enterprise Admin API key: in claude.ai, open **API** under **Organization settings**, click **Create key** in the **Keys** section, and select only Compliance API scopes.

Order matters. Enable the Compliance API for the organization first, and create a key with Compliance API scopes after that. You also need the primary owner or organization owner role to create the key, and its scopes can't be extended afterward.